**Questions and Answers: Pregnancy During a Trial**

The answers below describe what Anthropic's clinical-trial-protocol skill (anthropics/healthcare repository) places in subsection 8.3.9 of a preliminary protocol. They are not medical or regulatory advice.

*Whose pregnancies are reported?* Those of female participants and those of male participants' partners. In both cases the sponsor is notified within 24 hours of awareness.

*How is a pregnancy detected?* Women of childbearing potential (WOCBP) take a serum β-hCG test at screening and urine tests at subsequent visits. Participants also self-report a missed period or suspected pregnancy immediately.

*How does that compare with ordinary adverse event reporting?* Subsection 8.3.5 likewise relies on immediate self-report: participants raise any new symptom or health change, and a wallet card gives them a 24/7 contact number. Sites then have 24 hours from awareness to document an adverse event in the medical record and the electronic Case Report Form (eCRF).

*What goes on the pregnancy report form?* The estimated date of conception, the estimated due date and the pregnancy test result.

*What happens to the study intervention?* It is discontinued immediately upon confirmation, and no further doses are administered.

*How long does follow-up last?* Until the outcome is known, whether live birth, miscarriage, elective termination, ectopic pregnancy or stillbirth. Partner pregnancies are followed to outcome too. Information on the infant's health at birth is obtained if the participant consents.

*Must the participant join a registry?* No. Where a pregnancy registry exists for the intervention, the participant receives information about it and is encouraged to take part, but participation is voluntary.